# Decision guide: which filter finds which plugin marketplace

`GET /v1/organizations/plugin_marketplaces` in the Claude API lists the marketplaces that hold Plugins. It is available to Claude Enterprise organizations, but not to Claude Platform (Claude Console) organizations or organizations with HIPAA readiness enabled. Two query parameters narrow the list: `owner_type` and `source`.

| Goal | Query parameter |
|---|---|
| The organization's marketplaces | `owner_type=organization` |
| Members' personal marketplaces | `owner_type=user` |
| Marketplaces whose Plugins are uploaded | `source=manual` |
| Marketplaces synchronized from Git | `source=github`, `source=gitlab` or `source=public_git` |
| Anthropic's own catalog | None; `directory` is never listed |

**Looking for a place to upload Plugins?** Look among the `manual` marketplaces. A marketplace with source `github`, `gitlab` or `public_git` gets its Plugins by synchronizing from the Git repository that its owner connected, and nothing can be uploaded into it.

**Looking for the library marketplace?** This is the `manual` marketplace, owned by the organization, where uploads land when they name no marketplace, so it is among the results of this request:

```bash
curl "https://api.anthropic.com/v1/organizations/plugin_marketplaces?owner_type=organization&source=manual" \
    -H 'anthropic-version: 2026-10-21' \
    -H "Authorization: Bearer $ANTHROPIC_API_KEY"
```

If nothing has ever been put in the library marketplace, it has not been created yet and does not appear.

**Needing a marketplace that does not exist?** The Plugins API is the wrong tool for that job. Use claude.ai to create a marketplace, to connect one to a repository, or to delete one.